**How long does the transcript of a Claude Managed Agents session stick around after my job is done?**

It stays until you delete it. A session in Claude Managed Agents (beta, header `managed-agents-2026-04-01`) is a stateful resource, so its transcripts persist rather than disappearing when the work is finished. If you want a transcript gone, deleting it is your step to take, so plan for that in whatever code manages your sessions. On the data-handling side, Managed Agents is not eligible for zero data retention (ZDR), except for self-hosted Managed Agents under Legacy ZDR, and it is not eligible for HIPAA.